**Creating a Claude Managed Agents session returns a 400 that lists my MCP servers' hostnames as blocked. The agent definition looks fine. What did I miss?**

Look at the environment's network policy. Under `limited` networking, egress is denied by default, and that includes the MCP servers the agent declares. If they are not permitted, session creation fails with a 400 that names the blocked hosts.

Either of two changes fixes it: set `allow_mcp_servers: true`, or add each MCP server's domain to `allowed_hosts`. The first looks like this:

```json
{
  "networking": {
    "type": "limited",
    "allow_mcp_servers": true
  }
}
```

For the second route, the hosts named in the error tell you which entries are missing.